**Session thread (Managed Agents on Amazon Bedrock)**

A session thread, in the beta Claude Managed Agents API on Amazon Bedrock, is an execution thread within a `session`. Every session has exactly one primary thread. Beyond that, a session can have zero or more child threads, so the primary thread may be the only one present. The API represents each of them as an object whose `type` is `"session_thread"`.